A language-tutoring chat runs on Claude Sonnet 5.5 (`claude-sonnet-5-5`) through the Messages API. It keeps thinking to a minimum with the `between_tools` thinking type, and it tidies typos in old messages before resending the conversation. The developer wants to know what a move to Claude Sonnet 5.6 (`claude-sonnet-5-6`) disturbs.

Both habits are affected. Thinking can't be disabled on Claude Sonnet 5.6, and `between_tools` returns a 400 error; setting effort to `low` minimizes thinking. Edits to earlier turns return errors by default, so when the app sends thinking blocks back, everything before them stays unchanged.

The default effort, the setting that controls how much the model thinks, falls from `high` to `medium`. To keep the earlier level, a Python SDK request passes this argument to `client.messages.create`:

```python
output_config={"effort": "high"},
```

The price per token on Claude Sonnet 5.6 matches Claude Sonnet 5.5.